A platform engineer planning a large extraction job has two concerns: whether scaling up loosens the isolation around untrusted note text, and how many terminology lookups the job will trigger. The `batch.ts` runner of clinical-note-extract, a skill in Anthropic's experimental Claude for Healthcare plugin, reads files in trusted code that is not model-steered and spawns one tool-disabled process per note. This keeps the same security posture as the skill's no-tools worker while removing the orchestrator-context ceiling that holds the workflow path to a few dozen notes per call.

```
bun <skill-dir>/scripts/batch.ts <notes-dir> <schema.json> [out.jsonl]
```

Validation costs one connector call per distinct code, not per occurrence. A code that appears in hundreds of notes is therefore looked up once.